# Troubleshooting 1Password for Claude

These entries cover 1Password for Claude, the beta integration that fills 1Password logins during Claude's browser tasks. It is offered on paid plans (Pro, Max, Ultra, Team, Enterprise) with Claude Desktop on macOS and requires Claude in Chrome.

**I'm on a Team or Enterprise plan and see no way to connect 1Password.**
The integration is off by default on these plans. Ask an Owner or Primary Owner to open **Organization settings > Claude in Chrome**, confirm that **Enable for your team** is on, and then turn on **Password managers**.

**My Owner enabled it, but nothing was installed on my Mac.**
That is expected. Enabling it makes the connection options visible to eligible users, and you install and set up the required apps and extensions yourself.

**I don't know where to connect.**
After the requirements are met, Claude Desktop shows a banner when 1Password is detected, and a prompt appears in chat when a task needs a login. You can also go to **Settings > Connectors** (under **Customize**) in Claude Desktop and click "Connect" beside 1Password.

**Claude won't use a saved credit card.**
Only logins and one-time codes (TOTP) are supported. Credit cards, identities, and other item types are not.

**The 1Password extension locked down, and I never set up the integration.**
This is Agentic Mode, the extension feature that protects your vault when an AI agent controls the browser. It is on by default at the extension level and works without 1Password for Claude. Open the extension at any time to confirm it is active or to cancel the current task.